Every outbound call made by a sheet music cataloging service is listed on an internal wiki page, one row per URL path, with the vendor's stated terms beside it. A new hire is adding the row for the feature that has Claude read scanned scores and program notes, and needs the exact path that those terms refer to.

For Claude's PDF support, the applicable endpoint is `/v1/messages`, the endpoint of the Messages API. Both data handling statuses, zero data retention eligibility and HIPAA eligibility, are stated for that path.

The row needs two qualifiers to be accurate. Under zero data retention, PDF support is eligible, but restrictions apply to Covered Models. Under HIPAA, only PDFs sent inline through the Messages API qualify. A PDF uploaded with the Files API and referenced by `file_id` does not qualify, even though the message that references it is a Messages API request.